Claude usage bundle purchases are non-refundable. A bundle's expiration is not the same for everyone: when it expires depends on your plan and where you live. Bundles are discounted, prepaid usage credits sold on Pro, Max, Ultra, and Team plans. The Claude Help Center covers expiration details in one article for Pro, Max, and Ultra plans and in another on managing usage credits for Team and seat-based Enterprise plans.